**`document_integrity.result` in the geometry estimate**

`document_integrity.result` is a field under `model` in the claude-for-manufacturing plugin's geometry estimate, and `quote-build` treats two of its values very differently. With `foreign_geometry`, `quote-build` blocks: the design step failed, and no hours are derived from that model. With `not_checked`, it only degrades. Hours may be derived after Gate 3, the estimator's approval point, and the internal sheet says the integrity check did not run.